**Azure versus Anthropic hosting on Foundry: ten models apart**

Microsoft Foundry (hosted on Azure) covers adaptive thinking, Claude's per-request choice of whether and how much to reason, on 7 models through the Messages API. Microsoft Foundry (hosted on Anthropic) covers it on 17. The ten that only Anthropic hosting includes are Claude Fable 5.2, 5.1 and 5, Claude Mythos 5.2, 5.1 and 5, Claude Opus 5.6, 4.7 and 4.6, and Claude Sonnet 4.6. Every model that supports adaptive thinking with Azure hosting supports it with Anthropic hosting too.